**I'd love to schedule certificate renewal for our Claude MCP tunnel and stop doing it by hand, but I don't want a brand-new cert on every run. Any way to renew only when it's getting close?**

Add `--renew-before=720h` to the `renew-cert` command of the setup component. With that flag, the command does nothing while the server certificate has more than 30 days of validity left, so running it on a fixed schedule is safe. The option applies to Claude Platform MCP tunnels (research preview) installed with programmatic access, the flow that includes a `setup` service. For Docker Compose, run it from the `mcp-tunnel/` directory:

```bash
docker compose run --rm setup renew-cert --output=dir:/data --renew-before=720h
```